**Q: We use Claude Code through Claude Models on Google Cloud (Anthropic managed). I was told that fast mode isn't available there. Still true?**

Not since Claude Code 2.1.352 (December 17, 2026), which added fast mode on Claude Models on Google Cloud (Anthropic managed). The command for it is:

```
/fast
```

Three conditions came with it. First, it was added for two models: Opus 5.5 and the newest Fable. Second, Claude Desktop was excluded, so this addition doesn't apply there. Third, fast mode can be refused, and in that case Claude Code falls back to standard speed. A session on one of those two models may therefore still run at standard speed after you use `/fast`.